Dmitri contributes to the Model Context Protocol (MCP) and doubts the six-month release schedule will hold up. He plans to keep his own spreadsheet of delays to argue for changes later.

SEP-3398, the MCP release cycle proposal accepted 2026-10-14, already calls for such a review. After the first release under this process, the release managers who coordinate each cycle publish a retrospective. It covers five areas: wait times in the review queue, readiness at soft freeze (when review closes and scope is limited to Final, merged SEPs), SDK beta availability, emergency changes, and manager workload during the overlap between successive cycles.

If the findings convince Dmitri that something should change, there is a set route. Substantive changes to this release process follow the SEP workflow, so they go through a proposal rather than an informal adjustment.